# How to continue a turn that mixes client and server tool calls

Server tools on the Claude API normally ask nothing of your application. Claude runs them internally and works the results directly into its response, with no additional user interaction. One response shape still needs care: a client `tool_use` block, which your code must run, sitting beside a `server_tool_use` block that has no result block.

**Step 1. Read the missing result correctly.** The server tool call is not complete yet. Its result block arrives in a later response.

**Step 2. Run the client tools.** Execute each tool named in a `tool_use` block, passing it that block's `input`.

**Step 3. Append the assistant turn.** Keep the earlier messages and add the response's `content`, unchanged, as an `assistant` message.

**Step 4. Reply with results and nothing else.** The user message contains only the `tool_result` blocks for the client tools:

```json
{
  "role": "user",
  "content": [
    {
      "type": "tool_result",
      "tool_use_id": "toolu_01A09q90qw90lq917835lq9",
      "content": "15 degrees"
    }
  ]
}
```

Leave out any `text` block. Text after the results ends the turn early, and for a server tool that Claude called directly, the request then fails with a 400 error naming the unresolved server tool.

**Step 5. Send the same `tools` array** that the previous request used.

**Step 6. Look at the start of the next response.** When Claude called the server tool directly, the API runs it on this follow-up request, and the response opens with that tool's result block.